Drivers circling downtown open a parking app and ask its Claude API agent for a nearby garage with space. They are waiting in real time, and now and then a search drags on until they give up.

With a person waiting, the unit to limit is seconds. Two limits count seconds. The task timeout is the stop: the app's own code enforces it, and Claude cannot see it. The elapsed time shown to the model is the matching signal, which Claude can pace itself to but which nothing enforces.

The developer adds both. The timeout goes above what healthy searches need. The elapsed time, shown against that limit, is appended after the newest user message without rewriting earlier content, so the cached prefix still matches. An eval run follows, because pressure to finish can cost quality.